**A host check that never completes during resume**

When Claude Code isn't started for a resumed SSH remote session in Claude Desktop because a host check was left unfinished, a retry comes before anything else. The launcher becomes the thing to inspect only if the failure repeats and the host uses one to start Claude Code. Users see this case as `A check on the host didn't finish.`, with the longer text `Claude Code wasn't started, because a check on the host didn't finish.`